**Q: Pointed `processWrapper` at our launcher on a Mac. Code session in Claude Desktop on 3P won't start. What do I check on disk?**

Check that the launcher file exists and that it can be executed. Claude Desktop on 3P can't use a corporate launcher (the program your organization uses to start Claude Code) whose file is missing or isn't executable, and in either case the Code session doesn't start.

Look on the machine where the session runs. For a session on a macOS or Linux device, that is the device itself. For a macOS or Linux host reached over SSH, the launcher is named in the host's Claude Code managed settings. If the file is present and executable, move on to the format of the value and the Claude Code version the launcher runs.